**Q: I've built plenty of webhook receivers. I assume the Zoom plugin's meeting-events example returns a 500 when one of its handlers throws?**

It doesn't. The webhook endpoint in the Zoom plugin's "Meeting Details with Event Subscription" example (anthropics/knowledge-work-plugins) responds with HTTP 200 whether the event handler succeeds or throws. The stated reason is to prevent Zoom from retrying the delivery. The failure is not silent, though: the catch block logs the error along with the event name so that it can be investigated.

```javascript
try {
  // switch (event) dispatches to a handler here
  res.status(200).send();
} catch (error) {
  console.error(`Error handling ${event}:`, error);
  // Return 200 to prevent Zoom from retrying
  // Log error for investigation
  res.status(200).send();
}
```